**I've run payroll for years. What is The Guardian in isolved's Claude listing, and will it change a payroll run on its own?**

The Guardian is the feature for payroll teams described in the isolved People Cloud listing in the Claude marketplace. According to that listing, it analyzes every payroll run in real time and flags potential errors before the run closes. It also prepares fixes, but those go to an administrator for approval. On your second point the listing is explicit: "Nothing commits without sign-off." The Guardian does the analysis and drafts the correction, and an administrator decides whether the correction is applied. As with the rest of the connector, capabilities vary with the organization's isolved configuration and enabled services.